An `attestation` object on a Security posture control in Claude Platform's Compliance API has four fields: `state`, `attested_at`, `comment` and `attested_by`. The object can be shown while the attestation is not in effect. Here is an excerpt for `oauth_conditional_access`:

```json
"status": "not_attested",
"rating": "not_attested",
"attestation": {
  "state": "review_due",
  "attested_at": "2026-11-02T09:30:00.008771Z",
  "comment": null,
  "attested_by": {
    "type": "user_actor",
    "user_id": "user_01AbCdEfGhJkLmNpQrStUvWx"
  }
}
```